Results from a hotel group's Bing advertising shifted sharply last month, and the analyst responsible has to explain why. The account mixes several kinds of campaign, so the cause could sit in any of them. The skill built for this is `microsoft-ads-account-audit`, part of the Microsoft Ads Optimizer plugin that Automations.app offers in the Claude marketplace. It audits Microsoft Advertising (Bing Ads) accounts and diagnoses material changes in PPC (pay-per-click) performance. Its scope spans four campaign types: Search, Shopping, Performance Max and Audience. That range suits the analyst, because the same skill covers whichever of those four types holds the change. Like the rest of the plugin's 11 agent skills, it is read-only. She gets it by choosing "Add to Claude" on the plugin's page.